Monthly spend caps on the Claude API vary with the usage tier, the level that defines an organization's limits. Each cap is the maximum the organization can spend on the API within one calendar month.

| Usage tier | Monthly spend cap |
| --- | --- |
| Start | $500 USD |
| Build | $1,000 USD |
| Scale | $200,000 USD |

Build allows twice the monthly spend of Start, and Scale allows 200 times that of Build.